The checklist on a Linked billing app's page in the Claude Console includes a **Prove your domain** step that you can use before publishing. It lets you set the app's homepage and get the DNS record that shows you control the app's domain. Doing this early matters because a DNS change can take as long as 48 hours to take effect, and publishing can ask for that record. Start well ahead of the date when the app needs to be live. Linked billing is part of Claude Platform OAuth, which is in beta.